Code stays untouched in a Claude API cost project until the candidate changes have been ordered. Ordering needs a size for each one, so every candidate that the token profile makes relevant gets a savings ceiling first. How that ceiling is written depends on the data behind it, so that readers can distinguish estimated values from measured ones at a glance. This stage is called ranking the levers, and it yields the ordered shortlist.